A proactive loop is the Claude Code loop type triggered by an event or schedule with no human in real time. The summary of the June 30, 2026 article "Loop engineering: Getting started with loops" says that here you hand off the prompt. It suits work that is recurring and well-defined. It draws on the tools of the other loop types together, namely custom verification skills, `/goal`, `/loop` and `/schedule`, plus dynamic workflows.